**We want people tinkering with skills in Claude Enterprise, but we don't want untested stuff showing up for the whole company. We do have a champions group. What setup fits?**

That describes the "Open build, reviewed spread" posture. Turn Skill sharing on and set Publishing to "Requires review". Anyone can then build customizations such as skills and plugins for themselves, so experimentation continues, but promoting one to the entire organization has to pass a review. Whatever a member submits stays out of the organization library until a reviewer approves it. The posture depends on having people to do the vetting, such as a CoE or your champions group. Approvals come from Owners or anyone whose role has Libraries set to "Can manage".